The frontend-design skill in anthropics/claude-plugins-official lists three default typographic treatments to avoid and calls them "the commonest tells of a generated page." The first is accenting just a single word or phrase in a headline, for example by putting one word in italic, bold or a different color. The second is using all caps for labels. The third is adding unnecessary typographic labels above content.